Complete routing and an absence of escalations are reported differently in a business summary of a contract review. If the review raised no escalations, no status block appears. If it named approvers and every one has been routed, the block stays but shrinks to `**Escalation status:** [N] of [N] escalation targets routed.`, with N standing for the number of approvers named. Both rules come from the commercial-legal plugin's `stakeholder-summary` skill in Anthropic's claude-for-legal repository.